**Getting a standardized output format from a plugin command**

For output in a standard shape, a Claude Code plugin command can load a bundled template next to the file being processed. In Anthropic's example for API documentation, `@${CLAUDE_PLUGIN_ROOT}/templates/api-documentation.md` references the plugin's template and `@$1` references the API implementation the user names as the argument. The prompt requests documentation in the template's format, including endpoint descriptions, request/response schemas, authentication requirements, error codes, curl usage examples and rate limiting information. The command file is `commands/gen-api-docs.md`, and the plugin-dev command-development skill names the approach "Template-Based Generation".